An administrator who wants Claude Code's sandboxed commands to have limited reads in the home directory, with `~/work` open again and no read exceptions taken from other settings files, needs three keys in `managed-settings.json`. Denying `~/` goes in `denyRead`, re-opening the work folder goes in `allowRead`, and shutting out other files' exceptions is the job of `allowManagedReadPathsOnly`: `{"sandbox": {"filesystem": {"denyRead": ["~/"], "allowRead": ["~/work"], "allowManagedReadPathsOnly": true}}}`.